`virtualText` and `dir` are two display features that Claude Code 2.1.300 added for mods. `virtualText` belongs to a mod's prompt decorations: it is text drawn in the prompt box that never enters the draft and never becomes part of the submitted prompt. `dir` is a prop on a mod's `Text` and exists for right-to-left text. On Windows and in VS Code's terminal, the rows of such a `Text` read in the right-to-left direction and sit flush right.